The button CSS is Anthropic's set of style rules for the `claude-button` class, and the sample HTML of both Claude Platform OAuth buttons (beta), sign-in and Linked billing, depends on it. This excerpt shows a few of its declarations:

```html
<style>
  .claude-button {
    --claude-button-fill: #FFFFFF;
    --claude-button-text: #141413;
    --claude-button-border: #87867F;
    display: inline-flex;
    align-items: center;
    justify-content: center;
  }
</style>
```

The full block goes in the page's `<head>`.